**`prompt_suggestion` and other trailing events (Claude Agent SDK)**

`prompt_suggestion` is an example of a trailing system event in the Claude Agent SDK, meaning one that can arrive after `ResultMessage`. Although `ResultMessage` marks the end of the agent loop, a small number of such events may follow it. Iterate the stream to completion instead of stopping at the result:

```python
async for message in query(prompt="Summarize this project"):
    if isinstance(message, ResultMessage):
        print(message.subtype)
```

This Python loop has no `break`, so it consumes whatever comes after the result.